An online candle seller has her accounting, her storefront and a payment processor connected. On report day one of those connections fails, and she worries that she will get nothing at all.

She still gets a report, because of how the report-builder skill in Anthropic's Small Business plugin pulls data. Claude dispatches every source call in a single parallel batch, so all sources are tried simultaneously. The file `reference/data_sources.md` holds the metric-to-tool mapping that says which tool supplies which number. When a source errors or returns nothing, Claude records that fact and moves on with the rest. The skill's rule is direct: "Never block the whole report on one bad connector." A connector here is the link between Claude and one of the owner's business tools.